**Taking a note or commit message in a Claude Code mod**

A commit message or a note needs more room than a single line, which is all that a Claude Code mod's `Input` element offers by default. Giving the element a `rows` value of at least 2 lets it hold multiple lines.

```javascript
Input({ key: 'note', label: 'Note', placeholder: 'Write a note', rows: 4, onSubmit: noop })
```

In this JavaScript, `noop` stands for the mod's own submit callback. Two situations leave the field at one line even with `rows` set: running in the VS Code extension, and running a Claude Code version older than v2.1.301. Users on v2.1.301 or later see the rows in the terminal and in the Desktop app.